**Q: I work in quantum computing. Is it true Anthropic says Claude checks its circuit rewrites as well as making them?**

Yes. Among the uses it gives for the Claude Team plan for scientists, Anthropic says Claude rewrites fault-tolerant quantum circuits and verifies the changes. Its claim is that work which used to take specialists months per circuit can run largely on its own; no particular Claude model version is named. A related use Anthropic lists is testing hypotheses computationally: running numerical experiments, comparing the results against theoretical predictions, and generating publication-ready figures in a fraction of the time this used to take.